Tasting notes for a craft brewery's taproom menu are drafted by Claude, and the head brewer marks each draft out of 100. The developer loading those marks into an eval report wonders how the report can know that 8 is a terrible mark and not a good one.

It has to be told. In the hillclimb report's `state.json` (schema `hillclimb/v2`), each entry in `metrics` has an optional `scale`, the upper bound of the raw score range. When it is omitted, the default follows the metric's `kind`: 1 for `"binary"`, 10 for `"float"`, and 10 for `"judge"`. Any other ceiling, 5 or 100 for instance, must be set explicitly:

```json
{ "id": "brewer_mark", "kind": "float", "scale": 100 }
```

A pass/fail check or a ten-point rating in the same report can leave `scale` out, because the defaults already fit.